**Hooks config lives in `.claude/settings.json`, right? My repo has no such folder.**

Right. The hooks reference of the claude-automation-recommender skill, in the claude-code-setup plugin of anthropics/claude-plugins-official, says that Claude Code hook configurations go in `.claude/settings.json`. Hooks are commands that run automatically in response to Claude Code events. The layout looks like this:

```
.claude/
└── settings.json  ← Hook configurations here
```

A missing folder is a case that the skill anticipates: it tells Claude to recommend creating the `.claude/` directory if it doesn't exist. Because the skill is read-only and analyzes without modifying files, that step comes as a recommendation, and the skill won't create the directory itself.